**Checking once for MCP events and resuming later**

A script that periodically checks for new events needs a single fetch plus a marker of where it stopped. The experimental `mcpdo` client of the MCP Inspector provides this on modern connections (protocol 2026-07-28 or later) to servers that advertise the Events extension. Each run returns the occurrences along with a `cursor`. Supplying that value with `--cursor` continues from there, while omitting it begins at the present moment. The event is chosen by positional name and `key:=value` arguments, or by `--event-name` and `--event-arg`. This one-poll command is `events/poll`:

```bash
mcpdo @my-server events/poll deploy.completed region:=us-west1 --cursor cur_3
```